Choosing the `"stable"` release channel through `autoUpdatesChannel` still leaves Claude Code updating itself in the background, just along a different channel than `"latest"`. Stopping auto-updates completely takes an environment variable placed under the `env` key of a Claude Code settings file. The variable to set there is `DISABLE_AUTOUPDATER`.